At one machine shop everybody says "traveler" and "line," and the operations manager doesn't want reports written in words his floor never uses.

Group 5 of the onboarding interview in Anthropic's Claude for Manufacturing plugin exists for this. The skill has Claude ask: "Do you call it a job, a work order, or a traveler? And is it a cell, a line, or a work center?" It captures the plant's word for each of the six join keys (the fields used to link data across systems) and for its organizational units. Canonical names live in `join-keys.md`, but the plant's words are what gets displayed.

Where a plant word collides with one of the plugin's own build terms, both are recorded. "Work order" is the one that always collides, because maintenance systems call repair tickets work orders too.